**Q: What does a skill look like on disk in a Claude Code project, and how does it get triggered?**

Each skill in `.claude/skills/` is a folder containing a `SKILL.md` file plus any supporting files it needs, such as reference docs, templates or scripts. A skill named `deploy` would sit here:

```
.claude/skills/deploy/SKILL.md
```

There are two ways a skill runs. You can invoke it with `/skill-name`, in this case `/deploy`, or Claude can invoke it when it matches the current task to the skill. Both routes are open by default, and frontmatter in the skill lets you restrict invocation to only you or only Claude.